`--exec` is a Claude Code command-line flag that is passed together with `--bg`. On its own, `claude --bg` starts a Claude session in the background from a prompt. Adding `--exec` changes what gets started: Claude Code runs a shell command as a background job instead of a Claude session. This example runs `pytest -x` that way:

```bash
claude --bg --exec 'pytest -x'
```